A local historian has transcribed decades of town council minutes and wants a model to read a large stretch of them at once and then write a long chronology. He needs two numbers before he plans the work: how much text the model can hold in view, and how long its reply can be.

For Claude Haiku 5.5, the context window, which is the amount of text the model can work with at once, is 1M tokens. Output runs to 128K tokens. Tokens are the units in which the model counts text.

He sizes his batches of minutes to fit the 1M-token window and keeps each chronology within 128K tokens of output. Prompt length also affects price on Claude Haiku 5.5: prompts over 100K tokens cost $0.50 per million input tokens, compared with $0.10 for prompts under 100K tokens.